**Q: So our inspector pulled one bad part off the line. I figured the NCR in claude-for-manufacturing would just list a quantity of one and we'd move on. Is that how it counts?**

Usually not. The NCR contract in the claude-for-manufacturing plugin, which sets the shape of a nonconformance report, says the number of parts is "rarely just the one somebody found." Its rule is that if the cause could have affected the whole run, the whole run is suspect until proven otherwise. The contract keeps two separate fields: `qty_found` holds how many parts were found, and `qty_suspect` holds the scope. In your case the first could be one while the second covers the full production run, if the cause could have reached every part in it.